**Self-test: four exercises on Claude citations availability**

These exercises concern citations on Claude Platform, which let Claude back the claims in a response with exact passages from documents sent in the request. Try each one before reading its answer.

**1. Name the places outside the first-party Claude API where citations can be used, grouped by cloud.**

*Answer.* AWS has three: Amazon Bedrock, Amazon Bedrock (bedrock-runtime) and Claude Platform on AWS. Google Cloud has two: Claude Models on Google Cloud (Anthropic managed) and Claude Models on Google Cloud (Google managed). Microsoft Foundry completes the set. In each case the Messages API provides the feature.

**2. A spreadsheet has one row labeled "Bedrock" for citations support. What detail does it lose?**

*Answer.* Two distinct platforms carry that name. Amazon Bedrock is one entry and Amazon Bedrock (bedrock-runtime) is another, and both support citations in the Messages API for all models.

**3. True or false: because every Claude model supports citations, zero data retention (ZDR) applies to citations without conditions.**

*Answer.* False. The first half is correct, but the conclusion does not follow. The ZDR status of citations is Eligible with restrictions that apply to Covered Models.

**4. Which status carries the Covered Models restriction for citations: ZDR, HIPAA, or both?**

*Answer.* ZDR. The HIPAA status of citations reads Eligible with no such note beside it.

**Scoring hint.** Exercises 1 and 2 test where the feature runs, while 3 and 4 test its data handling terms. A wrong answer on 3 suggests that model availability was treated as a statement about retention.